**Subagent delegation: one step, bulky intermediates**

A subagent is a separate worker to which a Claude application hands a single self-contained step. As a cost lever it applies when that step generates bulky intermediate output, and the subagent can optionally run on a cheaper Claude model. The test for fit concerns the deciding model, meaning the one that makes the final call. When it needs the intermediate context in order to judge well, delegation is a poor fit and the step should stay with that model.